No network access, and writes limited to a few built-in runtime paths: that is the default state for Claude Code when it runs under the sandbox runtime (`@anthropic-ai/sandbox-runtime`, a beta research preview). For that reason, configure the runtime first and start Claude Code through it afterward. The configuration has two possible homes. One is a file of your choosing supplied with the `--settings` flag, and the other is `~/.srt-settings.json`.